**Comparing Three Tool Groups in the ClickUp Plugin for Claude**

The ClickUp plugin's listing in the Claude marketplace names 13 tools, meaning the individual operations the plugin provides: getTaskById, addComment, updateTask, createTask, searchTasks, searchSpaces, getListInfo, updateListInfo, getTimeEntries, createTimeEntry, readDocument, updateDocumentPage and createDocumentOrPage. Eight of them deal with something other than tasks and comments. They fall into three groups, compared below by the action each tool name begins with.

| Group | Search, get or read | Create | Update |
|---|---|---|---|
| Time tracking | getTimeEntries | createTimeEntry | none listed |
| Documents | readDocument | createDocumentOrPage | updateDocumentPage |
| Spaces and lists | searchSpaces, getListInfo | none listed | updateListInfo |

Time tracking is the smallest group, with two tools. Its names cover fetching time entries (getTimeEntries) and adding one (createTimeEntry), and no tool name among the 13 refers to updating a time entry.

Documents are the only group of the three with a tool in every column. The plugin supplies readDocument for reading, createDocumentOrPage for creating either a document or a page, and updateDocumentPage for updating a page.

Spaces and lists also have three tools, split unevenly between the two kinds of object. Spaces appear in one name, searchSpaces, while lists appear in two, getListInfo and updateListInfo. No listed tool name refers to creating a space or a list.

The arithmetic is two time tools, three document tools and three space or list tools, for a total of eight. The other five of the 13 are getTaskById, addComment, updateTask, createTask and searchTasks.